A key scoped to a single Claude organization is subject to that organization's address restrictions when it calls the Admin API or the Compliance API. A request with such a key from an unlisted public IP address is denied. Claude Enterprise and Claude Platform organizations both enforce this through IP allowlisting, a feature currently in beta.